Whenever a QA engineer sends his bug-hunting helper after a flaky test in Claude Code, it keeps digging far longer than he wants. He has been watching it and stopping it by hand. The helper is a custom subagent, an assistant defined in its own file, and the optional `maxTurns` frontmatter field sets the maximum number of agentic turns it takes before stopping.

```yaml
---
name: flake-hunter
description: Investigates flaky tests
maxTurns: 20
---
```

Reaching the cap does not discard the work. Claude Code returns the subagent's output marked as partial, and Claude can resume the subagent to continue. That partial marking requires Claude Code v2.1.246 or later. The name is camelCase and must match exactly, since Claude Code ignores an unrecognized field such as `max_turns` without reporting an error.